The maintainer of a huge application notices that features now land faster than anyone can tidy up after them. Duplicated logic and shortcuts pile up each week, which is what engineers call tech debt.

Block's Head of AI Capabilities, Bradley Axen, counted this among the two hardest problems Block had given Claude Fable 5, in an October 2026 Anthropic interview. The first was multiple-thousand-PR migrations, where Fable orchestrated the whole system that did the work. The second was keeping a codebase in the neighborhood of a million lines from growing tech debt every day. Block was shipping more pull requests (PRs) than ever, so its systems accumulated debt faster than ever, and a matching speedup in maintenance had been missing. Its answer was agents that made daily or weekly passes across a whole codebase asking, "How's it going in here? What do we need to clean up and consolidate?"